# How to adjust Claude Tag from a Slack channel without an admin

Claude Tag is Claude working in Slack channels. A channel member can change much of its behavior without asking an admin.

**1. Tell Claude in plain words.** Each of these requests changes one behavior:

- Output format: "remember for this channel: post reports as a table"
- Chattiness: "ask before posting anything longer than a screen"
- Following a thread: "stay quiet in this thread unless someone tags you"
- Scheduled work: "every morning at 9, post a digest of open threads"

**2. Check that it stuck.** These changes go into channel memory, the facts Claude saves while working in a channel. Ask "what do you remember about this channel?" and correct anything that is wrong.

**3. Switch models if needed.** Asking Claude in a thread to use another model switches that thread. Asking it to make a model the channel default changes the channel's **Model** setting, which picks the model that new sessions start on. The default can't be changed this way when the scope's **Channel member edits** setting is **Block**. (A scope is a channel, a workspace, or the whole organization.)

**4. Open the Configure page for more settings.** Each channel has a Configure page on claude.ai. Click **Configure** in the footer of any Claude reply in the channel, or send this message and follow the link Claude posts:

```
@Claude !configure
```

To edit settings there, you must be in the channel and also be a member of the Claude organization. Editing is closed to you if an admin has restricted it to admins.